Having heard of Anthropic's Agent SDK, a PHP developer plans to use it for a garden-centre assistant that looks up plant stock through his own functions and returns a tidy shopping list. He searches the PHP package for it and finds nothing.

The Agent SDK is not available for PHP. The official Anthropic PHP SDK does contain two helpers that match his plan:

- For calling his functions, there is a tool runner at `$client->beta->messages->toolRunner()`. It is in beta.
- For the fixed-shape list, structured output helpers are supported through `StructuredOutputModel` classes.

The choice of client decides whether he can use them. Through at least SDK version 1.22.0, neither works with `MantleClient` (Amazon Bedrock) or `Foundry\Client` (Microsoft Foundry): those have no `->beta` and don't take `StructuredOutputModel` classes. On those two he would write the manual tool loop and supply a raw schema.